**Switching off the 1M window altogether**

An engineering director asks Aiko, the platform administrator, to make every model behave as a 200K model in Claude Code. An earlier compaction point isn't what he wants; the larger window should be off.

Aiko's developers sign in through a Claude apps gateway, whose managed policies in `gateway.yaml` push environment variables into Claude Code. She adds one to the policy's `env` block:

```yaml
managed:
  policies:
    - match: {}
      cli:
        env:
          CLAUDE_CODE_DISABLE_1M_CONTEXT: "1"
```

Claude Code then treats every model as having a 200K window.

This variable isn't applied silently. In interactive sessions, each developer approves it in the security approval dialog before it takes effect, and declining exits that session. By contrast, `CLAUDE_CODE_AUTO_COMPACT_WINDOW: "200000"` makes terminal sessions compact at the 200K boundary and needs no approval.